After you switch VPNs or move to another network, something between your computer and Anthropic's servers may start rejecting requests with HTTP 403. An interactive Claude Code session already connected through Remote Control tolerates this for as long as three minutes, retrying throughout. Past that window it disconnects. Read the disconnect reason to find the culprit, because it says whether a network edge refused or whether the refusal came from a proxy, VPN, or firewall on your own network.